**Update Slack Workspace (Claude Tag, beta Organization API)**

Update Slack Workspace is the endpoint in Anthropic's beta Organization API that changes the Claude Tag settings a Slack workspace stores.

```
POST /v1/organizations/claude_tag/slack_workspaces/{id}
```

It performs a partial update. A setting left out is unchanged, while a setting sent as null is cleared, so the workspace inherits it. If any value is refused, no setting in the request is stored.